Numbers already shown in a drug's table row stay out of its paragraph, which interprets them for the asset under study and supplies only what the row left out, for instance durability, a subgroup or a further adverse event rate. This applies to rows in the Main rivals table or a category table; lacking either, the paragraph holds every figure. Programs listed together in a Main rivals group row are treated differently, since their figures belong in their Pipeline table rows and not the group's paragraph. The asset-comps workflow in `anthropics/life-sciences` calls this rule "Where the figures go".